**Q: Which cloud platforms want the release-style date inside the Claude Haiku 4.5 model ID, and how is each one punctuated?**

Three of them do, all with `20251001` but each in its own format:

| Platform | Model ID |
| :-- | :-- |
| Amazon Bedrock (bedrock-runtime) | `global.anthropic.claude-haiku-4-5-20251001-v1:0` |
| Claude Models on Google Cloud (Google managed) | `claude-haiku-4-5@20251001` |
| Claude Models on Google Cloud (Anthropic managed) | `claude-haiku-4-5-20251001` |

The bedrock-runtime ID wraps the name in a `global.anthropic.` prefix and a `-v1:0` suffix. The two Google Cloud options differ by a single character: the Google managed one joins the date with `@`, while the Anthropic managed one uses a hyphen and matches the Claude API ID exactly.